**Q: For sensitivity tables, I assume the dcf-model skill in Anthropic's financial-services repo lets Claude compute a few points properly and approximate the rest linearly. Is that how it works?**

No. The skill explicitly rules out linear approximations, along with placeholder text and any manual steps. Every cell in every sensitivity table must hold a formula that recalculates the full Discounted Cash Flow (DCF) for that cell's combination of assumptions. A typical model has 3 tables of 25 cells each, so 75 such formulas. The skill directs Claude to write them programmatically with loops, using openpyxl or Office JS depending on the environment.